# Design note: one `sessionStatusLine` value for a mixed Claude Desktop on 3P fleet

**Context.** An organization runs Claude Desktop on third-party (3P) on macOS, Linux, and Windows, and delivers its configuration from a bootstrap server, so a single response serves all three systems. It wants a status line, the line of text above the message box that comes from an installed program. The `sessionStatusLine` key goes in that same response, beside the other keys.

**Design.** The top-level `command` is required and runs on every system that has no entry of its own. `platformOverrides` adds a `command` under `win32` (Windows), `darwin` (macOS), or `linux`. Here macOS and Linux share one path, and Windows gets another:

```json
{
  "sessionStatusLine": {
    "command": "/opt/example/bin/status-line",
    "platformOverrides": {
      "win32": { "command": "C:\\Program Files\\Example\\status-line.ps1" }
    }
  }
}
```

Each `command` is a full path without arguments or shell syntax, and JSON needs every backslash in the Windows path doubled. The Windows file sits under `Program Files` because Claude Desktop accepts only that folder or `Program Files (x86)`, on the drive where Windows is installed.

**Rollout order.** Versions before 4.16336.0 reject the entire key once it contains `platformOverrides`, and they show no status line. The overrides therefore go out only after every device has updated.

**User approval.** A key from a bootstrap server applies after the user approves it in a dialog. The exception is a device that trusts the server's values without prompting.

**Other configuration sources.** In a macOS profile, a Windows registry policy, or the Linux configuration file, set `command` alone and leave `platformOverrides` out. The macOS profile and the Windows registry take the key's value as a JSON string.